**`client.beta().files()` and `client.beta().skills()` in the Anthropic Java SDK**

These are the beta Files and Skills services of the Anthropic Java SDK. Version 2.59.0 (2026-08-27) moved them to the generally available (GA) shapes. They stopped sending the dated beta headers `files-api-2025-04-14` and `skills-2025-10-02`, and they began returning the same shapes as the non-beta services, with `Beta` prefixed to the model class names. Raw HTTP requests that still sent those headers kept receiving the beta shapes.

```java
client.beta().files();   // same shapes as client.files()
client.beta().skills();  // same shapes as client.skills()
```